# Measurement plan for a Chat and Cowork unified pilot

A company on a usage-based Claude Enterprise plan lets one department try Chat and Cowork unified, the claude.ai chat experience that includes Cowork's features. The plan below sets rules for reading the Claude Enterprise Analytics API during the trial.

**Set aside each participant's first and last day.** On the day a user starts Chat and Cowork unified, and on the day it is turned off for them, their activity can be split between products. How it splits is not guaranteed, so those days are excluded from before-and-after comparisons.

**Expect leftover chat or Cowork activity.** Some activity, voice mode for example, can continue to be reported under chat or Cowork. A participant who appears in those counts and in the unified count on the same day has not necessarily left the pilot.

**Label windows that straddle the launch.** If the pilot begins midweek, that week's count can include a participant under chat or Cowork for the earlier days and under unified for the later ones. Monthly counts behave the same way whenever the window holds activity of both kinds, and the activity need not fall on the same day.

**Bound the cost requests.** The team's existing job calls the legacy cost and usage report endpoints, which remain supported. Omitting `ending_at` makes it default to the earlier of the current time and 31 days after `starting_at`. A six-week pilot therefore does not fit in one such defaulted range. A request made during the first month runs up to the present, possibly past the response's `data_refreshed_at` timestamp. Data after that timestamp is incomplete and earlier data might be too, so interim cost figures are marked provisional.